# Worked example: writing `paths` globs for a Claude Code rule

A repository named `shop/` has a rule file at `shop/.claude/rules/frontend.md`. Its `paths` frontmatter field holds glob patterns that limit the rule to matching files.

**Step 1: find the base directory.** Patterns are relative to it. For a project rule it is the directory containing the rule's `.claude` folder, here `shop/`. A user-level rule in `~/.claude/rules/` would instead use the session's primary working directory.

**Step 2: choose the depth.**

| Pattern | What it matches in `shop/` |
| - | - |
| `**/*.ts` | `.ts` files at any depth |
| `*.md` | `.md` files at any depth |
| `/*.md` | only `.md` files directly in `shop/` |
| `src/**/*` | every file under `src/` |
| `src/components/*.tsx` | `.tsx` files directly in `src/components/`, excluding subfolders |

**Step 3: combine extensions with braces and escape literal brackets.**

```markdown
---
paths:
  - "src/**/*.{ts,tsx}"
  - "/*.md"
  - 'photos \[2024/**'
---
```

The last entry targets a folder whose name contains `[`. Written as `photos [2024/**`, the `[` would start a bracket expression (like `[abc]`) that can't be read as one, and that pattern would match nothing while the other two kept working. The backslash inside single quotes makes the bracket literal.

**Step 4: count the expansion.** Brace groups multiply: `src/*.{ts,tsx}` becomes two patterns and `{a,b}/{c,d}/*.{ts,tsx}` becomes eight. The entire `paths` list of one rule shares a budget of 1,000 expanded patterns and 4 MiB, and patterns with no braces are not counted. Claude Code leaves a pattern unexpanded if it would exceed the budget, and its literal braces then match no files. This rule spends two.